**Q: Writing the recovery function for my message thread client. My local history has `cache_control` on several message blocks that I tagged myself. Resend it verbatim?**

Clean it first. Recovery on a Messages API message thread (beta, header `message-threads-2026-08-12`) means a replay: after an error such as a 404 `thread_not_found`, you send the full conversation from your own copy in a new request with `"thread": {"type": "create"}`. If you put breakpoints on message blocks yourself, strip `cache_control` from the earlier messages and keep one on the last block.

Remember the ceiling while you rebuild the request: anything sent with `thread` can hold at most 4 breakpoints, counting the top-level one and those on `system` and `tools`, and a fifth is rejected with a 400 `thread_unsupported_request`.